Setting up zones and rules, acknowledging faults and generating reports are three fleet actions that can be carried out inside a Claude conversation, according to a listing in the Claude marketplace on claude.com. The user brings live data from MyGeotab into Claude and then acts on it there, with no need to leave the conversation. These claims belong to the listing for the MyGeotab MCP plugin.